An accounting firm that wants every client's books in a single place, handled according to its own standards, can have Claude assist with routine jobs like transaction categorization and statement reconciliation. Nothing is saved until the accountant signs off on the change. The tool for this is the Intuit Accountant Suite plugin, which became available as a U.S. beta on December 8, 2026.